Adaeze leads a quality assurance team and is writing a short memo proposing a browser automation add-on for Claude. Her director always asks two things about a new tool: who makes it, and how many times it has been installed. She needs a figure she can cite and a place it came from.

The Claude marketplace listing for the Playwright plugin, at claude.com/marketplace/plugins/playwright, answers both questions. It names Microsoft as the maker and describes the plugin as a browser automation and end-to-end testing MCP server. The listing showed 319,887 installs. That number is a count of installs as displayed on the listing at one moment, so Adaeze's memo should report it as what the page showed: 319,887 installs of Microsoft's Playwright plugin.